**Is `x-api-key` still required by the Claude API?**

*Our older integration sends `x-api-key` on every Claude API request, and I thought it was mandatory. We're moving to access tokens, so do I just drop the token into that header?*

No on both counts. The `x-api-key` header is optional: it is a legacy fallback for `Authorization`, and it accepts a Developer API key. Access tokens don't go in it. Send your access token this way:

```
Authorization: Bearer <token>
```

The `Authorization` header takes either an access token or a Developer API key. Requests that still carry a Developer API key in `x-api-key` can omit `Authorization`, but the ones switching to access tokens need the Bearer form.